**Reading the grid in `trajectory/scores.tsv`**

`trajectory/scores.tsv` lays out eval scores as a grid for the `/claude-api hillclimb` workflow, where a Claude-powered app is changed and re-scored against a fixed eval over several rounds. Rows are cases and columns are rounds. A cell holds the mean score that the case earned on the primary metric in that round. Reading along the row for `case_17` shows its history from one round to the next, while reading down a column shows how every case fared in a single round.